The browser toolset (`browser_toolset_20260801`) in the Claude API is made of member tools, the individual browser actions, among them `navigate`, `read_page`, `left_click`, `type` and `screenshot`. Claude often calls several in one turn. Every call is a `tool_use` block in which `name` holds the member tool, `toolset_name` is `"browser"`, and `input` contains only that member's parameters. A call to `read_page` has these identifying fields, with the rest of the block omitted:

```json
{"type": "tool_use", "name": "read_page", "toolset_name": "browser"}
```